Input at $2 USD and output at $10 USD per million tokens is a price pair that covers two models in Anthropic's Claude Platform cost and intelligence benchmarks. The first is Claude Sonnet 5. The second is Claude Sonnet 5.5, for the runs dated September 24, 2026, which Anthropic costed with input and output rates identical to those of the earlier Sonnet version.